**The unchanged baseline request**

The unchanged request in Anthropic's October 2026 prompt cache test was a byte-for-byte repeat of an earlier Messages API request. On a cached conversation of about 101,000 tokens, it read every token from the cache and wrote none. It did not include a new turn; adding one of about 25 tokens raises the prompt-side cost by under $0.001 USD. The test covered Claude Fable 5.1, Claude Opus 5.5, Claude Sonnet 5.5, and Claude Haiku 5.5.